Banks and accountants receive the outputs that owners forward from Anthropic's Small Business plugin, which is why a built skill must flag absent data by name and never make up a figure. Three further habits apply: point to the exact record (such as "USD 412 on the Continental file, line 34") instead of saying "Some discrepancies," use the owner's own words rather than accounting or marketing language, and give one preferred route with an escape hatch instead of three choices. `skill_authoring.md` groups these under "Rules every built skill inherits."